**Briefing: What the Claude Marketplace Listing for Backdrop Shows**

*Subject.* Backdrop is a Claude marketplace plugin that provides an open gallery of animated backgrounds for Claude Desktop. Its listing is at https://claude.com/marketplace/plugins/backdrop and carries an "Add to Claude" button, which opens in a new tab.

*Maker.* The listing credits the plugin to BasaltLabs with the line "Made by BasaltLabs."

*Developer tier.* The marketplace shows a field called the developer tier, and for Backdrop its value is "Verified." The listing explains the label in these words: "Verified plugins come from developers whose identity Anthropic has verified." The explanation concerns who the developer is. Two parties are therefore involved in different roles: BasaltLabs made the plugin, and Anthropic verified the developer's identity.

*Contents.* Under the heading "What's included," the listing names a single component. That component is register.tsx, and the listing gives its type as "Hook." No other component appears under that heading.

| Item | Value for Backdrop |
|---|---|
| Offering | Open gallery of animated backgrounds |
| Application | Claude Desktop |
| Made by | BasaltLabs |
| Developer tier | Verified |
| Included component | register.tsx (Hook) |